So that a typed-in number in a comparable company spreadsheet can be traced, each such cell needs a comment stating either exactly where the figure came from or why it was assumed. Links to SEC filings, data provider pages and reports are attached to cells wherever they apply. Both requirements, comments on all hard-coded inputs and hyperlinks where applicable, are listed in the Excel formatting checklist of the comps-analysis skill in Anthropic's financial-services GitHub repository.